A wholesale buyer pastes part of an assistant chat into a team message to ask a colleague about prices. The excerpt includes her order's identifier, and the supplier's developer, whose server requires sign-in, wonders whether the colleague could now edit the order.

SEP-2567 (created 2026-03-11, status Final), which replaces Model Context Protocol (MCP) sessions with explicit state handles, warns of this: a handle such as `basket_id` in a chat log could become an unauthenticated capability. On an authenticated MCP server, the ID should be only a name, and the server should check `(id, auth_context)` on every call. Google Doc IDs work this way: they sit in URLs and browser history, and access is controlled by ACL rather than by ID secrecy. The developer therefore validates the caller's authorization against the basket each time `add_item(basket_id, ...)` runs.